A freelance mobile developer works alone and wonders whether a guide about measuring the value of an AI coding tool was written only for big companies. The Claude Code ROI Measurement Guide, in the GitHub repository anthropics/claude-code-monitoring-guide, names him as part of its audience. Its README says: "Whether you're an individual developer or managing a large engineering team, this guide provides the tools and metrics needed to make data-driven decisions about AI coding assistance." ROI stands for return on investment. The stated aim is the same for one person as for a manager of a large team: decisions based on measured data. For the freelancer, that means following the guide to track items such as total spend, cost per session and commit frequency for his own Claude Code use, then deciding from those numbers.